Nadia finds an access key hardcoded in her team's old reporting tool. She plans to commit the analysis and circulate it, and she doesn't want the key copied along.

The Code Modernization plugin for Claude Code keeps secrets out of shared artifacts, according to its README. Discovered credentials are masked, for example as `AKIA****`, and inventoried in a gitignored file, `SECRETS.local.md`. Outside git, the inventory goes to `~/.modernize/<name>/`, where `<name>` is the label chosen for the system. The `harden` command puts the hunks that remove credentials into a separate gitignored patch.

When Nadia needs the real values, she can use `--show-secrets`, which writes raw values into the quarantine file only, leaving the shared outputs masked.